**From a plain-language question to a table, pivot or chart**

A table, pivot or chart built on live company data can appear right inside a Claude conversation after a question phrased in ordinary words. Locating the right tables, building the query and checking it before the result is shown are all handled by Claude, according to the marketplace listing that describes this workflow. The listing belongs to the Millentic connector, which brings a company's business data into Claude.